**Q: What permission does an app need to fetch the join token for live streaming a Zoom webinar?**

A: It needs one of Zoom's classic `webinar_token` live streaming scopes: `webinar_token:read:live_streaming` or its admin form, `webinar_token:read:admin:live_streaming`. According to the classic OAuth scopes reference in the partner-built Zoom plugin, which lives in Anthropic's knowledge-work-plugins repository, both have the description "View live streaming webinar token information". Each is associated with exactly one API, Get a webinar's join token for live streaming. Other live stream APIs sit elsewhere: Get live stream details is under the webinar read scopes, and Update a live stream is under the webinar write scopes.